A release-management bot connects to a GitHub MCP server that its team trusts. Most of the server's tools can run unattended, but the team wants one particular tool to stop for sign-off, and they had planned to split the server in two to get that.

No split is needed in Claude Managed Agents (beta). An `mcp_toolset` entry, which exposes an MCP server's tools to the agent, accepts the same `configs` array of per-tool overrides as the agent toolset. Each entry's `name` is the tool name that the MCP server reports. In this Python entry, `reported_tool_name` holds that name:

```python
github_toolset = {
    "type": "mcp_toolset",
    "mcp_server_name": "github",
    "default_config": {
        "permission_policy": {"type": "always_allow"},
    },
    "configs": [
        {"name": reported_tool_name, "permission_policy": {"type": "always_ask"}},
    ],
}
```

`always_allow` runs calls without a check, and `always_ask` holds each call to the named tool until you approve it.